**Comparison: which actions count in each attribution path of the Common Room roi-attribution skill**

The roi-attribution skill, one of the skills in the partner-built Common Room plugin for Claude, offers three ways to relate rep activity to Salesforce opportunities. They treat action status differently.

| | Path A: domain match | Path B: spot check | Path C: correlation |
| --- | --- | --- | --- |
| Activity data | `commonroom_query_analytics` action rows | `list_action_logs` per contact | `records` by `["month"]` |
| Status rule | Only `status: "succeeded"` can source; `started` and `failed` cannot | Only `succeeded` logs qualify | Failed and in-progress sends are included |
| Result | Sourced, influenced or not attributed | Sourced candidate | "correlation, not attribution" |

In path A one contact may appear in several rows, and the first touch reported is the earliest action that qualifies. "Sourced" requires a successful sourced action on the company's domain before the opportunity was created and inside the lookback period. "Influenced" requires any action before close. The outcome is account-level unless a contact the rep acted on (`recordId`) is found on the opportunity, which raises it to contact-level.

Path B also looks for the earliest success before creation, starting from `since`, the created date minus the lookback. The log's action must match the `sourced_actions` in the definition agreed with the user. Research is absent from these logs, which hold workflow sends and segment changes. The check takes about 2 calls per contact and stops if a test contact returns "Contact actions are not enabled".

Because path C's monthly counts mix statuses, the skill has Claude call them attempts and not successful actions. A CRM lead-source field shown there is the customer's own channel label and is never presented as Common Room attribution.